**My Claude API prompts are a big fixed preamble followed by rows retrieved for each query. Surely automatic caching can only help?**

Here it adds cost. Automatic caching (the top-level `cache_control` field) places its breakpoint, the end of the cached prefix, on the last cacheable block. In your prompt that falls after the retrieved rows. Those bytes are unique, so each request pays the cache write premium on content that no later request reads back. Per-request context or a one-off question at the end causes the same surcharge.

Mark the end of the shared portion explicitly instead. If the preamble is your system prompt:

```json
"system": [
  {"type": "text", "text": "<shared preamble>", "cache_control": {"type": "ephemeral"}}
]
```

The rows and the question then follow the marker.